**Got `stop_reason: "pause_turn"` from the beta Claude Messages API. Should I add a user message saying "continue"?**

The way to continue is to send the response back as-is in another request. A `stop_reason` of `"pause_turn"` means the API paused a long-running turn, and the turn picks up when you return what you received. In practice, you resend the request with the paused response's content, unedited, at the end of `messages` in an `assistant` message.

That follow-up request also sends the resumption token or disables `resumption`. If the paused response's `stop_details.resumption` has `type: "available"`, take its `token`, an opaque string that continues the turn, and set `resumption` to `{"type": "enabled", "token": "..."}` within 24 hours.